**When Claude Code changes models, and how to tell**

A drop in answer quality often prompts the suspicion that a different model has been swapped in. Claude Code doesn't silently change model versions. When replies seem less capable than expected and no error is shown, the cause is usually the state of the conversation rather than the model itself.

A fallback model is a substitute that answers in place of the model you selected. Claude Code can switch to one in three cases, and each leaves evidence.

1. **A configured `--fallback-model`.** After an availability error, this model takes over for that turn only. The evidence is a notice in the transcript; the `/model` command shows no change.
2. **An unavailable default on Amazon Bedrock or Google Cloud's Agent Platform.** A startup check can find that your default model is unavailable, or your account can lose access to it in the middle of a session. Running `/model` reveals the switch.
3. **Automatic model fallback.** On Fable models, Opus 5.5, Sonnet 5.5, and Opus 5, this feature moves the session to the flagged category's fallback model, provided that category has one. A notice appears in the transcript, and `/model` shows the change too.

The `/model` command therefore catches the second and third cases, while the first has to be found by reading the transcript.

An unexpected model can also come from your own setup, with no fallback involved. An earlier choice made through `/model`, or an `ANTHROPIC_MODEL` environment variable, may have put the session on a smaller model than you intended. Running `/model` confirms which one is active.